**Our group has a parent company and a few sister subsidiaries. How does the Anthropic Terraform project's contributor agreement decide who "You" is in a setup like ours?**

The Individual Contributor License Agreement (CLA) v2.2 for the Anthropic Terraform project defines "You" as the copyright owner, or the legal entity authorized by the copyright owner, that is making the agreement with Anthropic, PBC. For legal entities, it groups related ones together. The entity making a contribution, plus every other entity that controls it, is controlled by it, or is under common control with it, is considered a single Contributor. A parent that controls the contributing subsidiary, and sister companies under common control with it, fall within that one Contributor.